Harvest is a plugin listed in the Claude marketplace. It lets users track time and review projects, budgets and invoices in Harvest without leaving Claude. The plugin works with the records that the user's Harvest account already has access to, and it acts as the signed-in person within that person's Harvest role and permissions. Its marketplace listing on claude.com offers an "Add to Claude" link.